**Ingress rule for calling a Google API (Claude Tag)**

The "Call a Google API" ingress rule lets the identity behind a Claude Tag Google Cloud identity connection call one API, such as `storage.googleapis.com`, in a project inside a VPC Service Controls perimeter. The identity is the service account, or the federated identity when the connection names none. Its IAM roles still decide what it can read or change. To allow less, limit the rule to specific methods where Google supports that. Because the rule admits the identity from any network, the perimeter doesn't stop someone who steals its credentials.